**We keep tweaking our prompts by gut feel and I want to measure them instead. Does "Claude with Amazon Bedrock" on Claude Academy teach anything about testing prompts?**

It does, in the part called "Prompt evaluations". That part has six lessons. It starts with prompt evaluation itself and a typical eval workflow ("eval" is short for evaluation). Next come generating test datasets and running the eval. The last two lessons deal with grading, one on model-based grading and one on code-based grading, so both approaches get separate treatment. A quiz on prompt evaluations closes the part, and the course places it just before the prompt engineering lessons.